**Someone said Claude for Government shows up under Palantir on the FedRAMP Marketplace. Is that actually where to look?**

Yes. Claude for Government's FedRAMP High authorization is listed on the FedRAMP Marketplace under Palantir Federal Cloud Service – Supporting Services. Anthropic gives the reason: Claude for Government runs on Palantir's FedStart platform. The product operates in the Claude Desktop app and connects to a dedicated government environment inside Palantir's FedRAMP High boundary, which is why the listing carries Palantir's name. To obtain the documentation package, Anthropic asks customers to submit a request directly to FedRAMP using the FedRAMP Package Access Request Form.